**I thought holding out data was mandatory. My eval scores how well a Claude-powered app orders items pairwise across cases. How do I carve a test set?**

Don't carve one. Pairwise ordering is a cross-case metric, like ranking or anything else that fragments inside a slice, and hill-climbing on such a metric uses no split. The same exception covers a small eval set.

Do three things instead:

1. Score the whole set every round.
2. Use reps, meaning repeated runs of each prompt, to tighten the noise.
3. Have the analyzer, which reads transcripts and proposes changes, open a few targeted failure transcripts rather than a fixed slice.

The cost is that nothing is held out, so per-round scores get labelled directional in the report and the headline isn't one to publish.